**One response has both `list_packages` and `wait`, with tests still running. Hold or answer?**

Answer both now. In an async tool loop on the Claude Messages API, holding means leaving a `wait` call unanswered until background work finishes or a time limit passes. Doing that here would keep Claude from seeing the first result of `list_packages` for the length of the hold. Whenever `wait` arrives beside another tool, every call in the response gets a result right away.

Anthropic's Python tutorial enforces this by allowing a hold only when all of the response's tool calls are waits:

```python
limit = 0
if all(call.name == "wait" for call in calls):
    limit = MAX_WAIT_SECONDS
```

Here `MAX_WAIT_SECONDS` is 600, and a mixed response keeps a limit of 0.